Kwame, a machine learning researcher, set out to fix one bug in the Anthropic SDK for Python. Along the way he corrected an unrelated mistake, tidied the layout of two files, and noticed that a lock file had changed on its own. He would like to send everything for review at once.

The CLAUDE.md guide in `anthropics/anthropic-sdk-python` rules that out: it requires one logical change per pull request. It lists what goes elsewhere, namely unrelated fixes, formatting, and incidental `uv.lock` changes. All three of Kwame's extras are on that list.

He therefore keeps only the original bug fix and its test in the pull request. The unrelated fix and the formatting are moved out of it, and the incidental `uv.lock` change is removed from the diff.